**Identifying end customers when Claude runs through a cloud provider**

A platform that reaches Claude through Microsoft Foundry, Google Cloud or AWS can still give each end customer an opaque ID. The steps and the level of support aren't uniform, because they depend on which cloud platform and which model is in use. Linking the cloud account to the Claude organization is necessary in some situations. The feature is user profiles, and its cloud setup is worth checking ahead of the first profile.